Habit leads a developer at a furniture-rental shop to write compose files with floating image tags and default container privileges. For the tunnel in front of his stock-lookup MCP server, he wants builds that stay the same between deploys and containers that can do very little.

The reference `docker-compose.yaml` for MCP tunnels on Claude Platform (research preview) already does both. It pins images by SHA-256 digest, for example `cloudflare/cloudflared@sha256:0e56c13c7058fcef9c4f0e7d83372f82330548dbf8f8b366f3d8b506526d93b2`. It also gives each tunnel stack container (`setup`, `cloudflared` and `mcp-proxy`) the same block:

```yaml
user: "65532:65532"
read_only: true
security_opt:
  - no-new-privileges:true
cap_drop:
  - ALL
```

These lines make the container run as non-root on a read-only filesystem, with privilege escalation disabled and all Linux capabilities dropped. The file is a reference approach, and adapting it to the shop's security requirements is his responsibility.